**Dropping unwanted activity types from the feed**

Sometimes it is easier to name the activity types you do not want than the ones you do. In the Claude Compliance API, `GET /v1/compliance/activities` supports this by taking a list of types to omit, for example `user_logged_out`, in `exclude_activity_types[]`. Choose between excluding and including for each request: sending it together with the inclusion filter `activity_types[]` is not allowed.

```
GET /v1/compliance/activities?exclude_activity_types[]=user_logged_out
```